# Checklist: removing duplicate weight from a TypeScript Agent SDK deployment

Two unrelated kinds of duplication can enlarge an application built on the TypeScript Agent SDK. Check each one separately.

## Duplicate libraries in a bundle

The root entry, `@anthropic-ai/claude-agent-sdk`, inlines private copies of `zod` and `@modelcontextprotocol/sdk`.

- [ ] Confirm that you bundle the SDK together with your own dependencies. If you do, import from `@anthropic-ai/claude-agent-sdk/core`.
- [ ] Confirm SDK v0.3.282 or later, and TypeScript 5.0 or later for the entry's types.
- [ ] Check the two libraries in your `node_modules`. The `/core` entry imports them from there, at the ranges that the SDK's `peerDependencies` declare, so a bundle that already includes them carries no second copy.
- [ ] Leave no root import in the same process, since loading both entries duplicates the SDK's classes and state.

## Duplicate Linux binaries in `node_modules`

The SDK's native Claude Code binary comes in a platform package. A package manager that ignores npm's `libc` field, such as Yarn 1.x, installs both the glibc and musl packages on Linux, which roughly doubles the install size.

- [ ] Confirm Agent SDK v0.2.141 or later, where the SDK still launches the correct variant when both are present.
- [ ] In a container image, delete the package that does not match the libc of the runtime. On x64 with glibc, run `rm -rf node_modules/@anthropic-ai/claude-agent-sdk-linux-x64-musl`.
- [ ] Expect only a temporary gain on a development machine, where Yarn puts the package back at the next dependency change.